**The `enabledPlugins` exemption in sec-default**

Under Claude Code's sec-default mod, a `user`-tier plugin keeps its own name at `tool.register` exactly when managed `enabledPlugins` turn on the id that the engine recorded for it. The id is `<name>@<marketplace>`, the settings key the loader resolved and never the plugin's manifest; its name is everything before the last at-sign. Ids are compared as the engine compares them: NFC, then lower case. No match exists for a `--plugin-dir` plugin (always `<name>@inline`), a same-named plugin from another marketplace, a name that only folds to the organization's, or an id listed only in `prependPlugins` or `appendPlugins`.